# How to add a custom property or a custom association label in HubSpot

A property is a field on a HubSpot CRM record, and an association label names a kind of link between two records. Both can be customized through the endpoints that the hubspot plugin in anthropics/claude-tag-plugins lists in its API reference.

**To add a property**

1. Check what already exists. `GET /crm/v3/properties/{type}` returns all properties for an object type such as `contacts` or `deals`.
2. Inspect any close match. `GET /crm/v3/properties/{type}/{name}` gives one property's full definition, including `options[]`.
3. Choose a `type` from `string`, `number`, `date`, `datetime`, `enumeration`, `bool` or `phone_number`.
4. Choose a `fieldType` from `text`, `textarea`, `number`, `date`, `select`, `radio`, `checkbox`, `booleancheckbox`, `file`, `html`, `phonenumber` or `calculation_equation`.
5. Send `POST /crm/v3/properties/{type}` with the body below, in which `options` is optional.

```
{name, label, type, fieldType, groupName, options?}
```

**To add an association label**

1. Send `POST /crm/v4/associations/{from}/{to}/labels`, where `{from}` and `{to}` are the two object types. The same path accepts `PUT` to rename a custom label and `DELETE` to delete one.
2. Read the type IDs and labels for that pair of object types with `GET` on the same path.
3. When linking records with the custom label, set `associationCategory` to `USER_DEFINED`. The other value, `HUBSPOT_DEFINED`, is for HubSpot's built-in association types.

The two features use different API versions in their paths: properties sit under `/crm/v3/`, while association labels sit under `/crm/v4/`.